"Nobody on my team deleted it," says Oluwaseun, a platform lead at a game studio, after the server entry used for redirecting Claude Code traffic disappears. He suspects that it went away along with something else.

That entry is an agent proxy destination, a server to which a rule can send a session's allowed outbound requests. The Compliance API (GET `/v1/compliance/activities`) explains its removal in the `ccr_agent_proxy_destination_deleted` activity, through two fields:

- `deleted_with_profile` is true when the destination was removed as part of deleting its whole agent proxy profile, the policy bundle named by `profile_id`.
- `cascade_trigger_credential_id` is set when a cascading DeleteAgentProxyCredential removed the credential that served as the destination's client TLS credential.

At most one of the two is set. If Oluwaseun finds both unset, the deletion came from a direct DeleteAgentProxyDestination call, and the activity's `actor` is where he looks next.